**Coming from screenshot-driven automation, I figured pixel clicks are the reliable default. Any reason to bother with element references?**

On pages with a usable accessibility tree, references are the better choice. In the Claude API's browser use tool (`browser_toolset_20260801`), a reference is a tag such as `ref_2` from `read_page` or `find` output. It survives the layout shifts and reflows that make pixel coordinates fragile, and it lets Claude act on controls that are hard to click with a pointer.

You aren't locked into one style. Supported models like `claude-sonnet-5-5` use both and switch according to what the page exposes. Your prompt steers that choice, and so does what your executor returns. Coordinates remain the fallback for content that the tree doesn't describe.